A Bedrock service that checks prompt size before calling Claude Fable 5.2 or Claude Mythos 5.2 rests on an unverified assumption. The Claude feature behind such a check is token counting, which is generally available on Amazon Bedrock for Claude overall. For these two particular models on Bedrock, support has been neither established nor ruled out, which is why its status there is recorded as unconfirmed and not as supported or unsupported.